An analytics dashboard for a language-learning app groups logged requests by Claude model version. Its parser takes the last number in the model name as the minor version, and now one chart shows a release numbered 20251001.

The parser met an older style of ID. Claude models from before the 4.6 generation carry a snapshot date at the end of their Claude API model ID:

```text
claude-{name}-{major}-{minor}-{YYYYMMDD}
```

Read against that pattern, `claude-haiku-4-5-20251001` has the name `haiku`, major version 4, minor version 5, and a date written as year, month and day. The model is Claude Haiku 4.5, and the date identifies the snapshot.

The fix is to treat a trailing eight-digit segment as a date. It should be optional, because IDs from the 4.6 generation onward, such as `claude-opus-4-7`, have none.